**Can I read a Claude response that failed to deserialize in Rust?**

*Experienced Rust dev here. Typed clients usually leave me with nothing when a payload doesn't fit the struct. If that happens with the Anthropic Rust SDK, is the response lost?*

You can still get at it. When a response doesn't match its type, the Anthropic Rust SDK (beta) fails the call with `CallError::Decode`. On that error, `unvalidated::<Message>()` returns an `Option`, and the value inside lets you read the response field by field:

```rust
match client.messages().create(params).await {
    Ok(message) => println!("{}", message.id),
    Err(CallError::Decode(error)) => {
        eprintln!("{error}");
        if let Some(message) = error.unvalidated::<Message>() {
            println!("{}", message.id()?);
        }
    }
    Err(error) => return Err(error.into()),
}
```

Watch the syntax difference: a validated message exposes `message.id` as a field, whereas the unvalidated one uses the fallible method `message.id()?`.